`client.messages().create()` is the Anthropic Rust SDK (beta) call that sends a message request to the Claude API and returns the reply once awaited. It needs a client, made by `Client::from_env()?`, and parameters built from `MessageCreateParams`, `MessageParam` and `Model`, all found in `anthropic::types::messages`. The reply's `text()` method gives its text.

```rust
use anthropic::{
    Client,
    types::messages::{MessageCreateParams, MessageParam, Model},
};

#[tokio::main]
async fn main() -> anthropic::Result<()> {
    let client = Client::from_env()?;

    let params = MessageCreateParams::builder()
        .model(Model::ClaudeOpus5_6)
        .max_tokens(1024)
        .messages([MessageParam::user("Name a use for Rust")])
        .build();
    let message = client.messages().create(params).await?;
    println!("{}", message.text());
    Ok(())
}
```